**Q: If I never set `egress.mode` for self-hosted Claude Managed Agents sandboxes on Kubernetes, they get normal outbound internet like any pod, right?**

No. The default is `closed`. The `egress.mode` value in `cma-values.yaml` decides what sandboxes can reach:

- **`closed`:** your servers and the dispatcher, with no DNS server.
- **`publicInternet`:** your servers, the dispatcher, a DNS server and the public internet.
- **`gateway`:** your servers, the dispatcher and, through the egress gateway, the hosts that you list.

The dispatcher is the component that gives each session its own sandbox pod.

This choice matters for security, because a prompt injection can make an agent send data to any address its sandbox can reach. Pick the narrowest of the three modes in which your agents' commands still work.